# `thread.Params.Container` after a failed automatic resume

`thread.Params.Container` needs attention before a retry on an Anthropic Go SDK message thread (beta). When an automatic resume of an early-stopped turn fails or you leave its stream, the thread keeps that call's container, along with its `System` and `Tools` if the call created the thread. If the call started the container, clear `thread.Params.Container` first, or set it to just its `Skills` if it has any.